**Q: How do I hide the Good response and Bad response buttons in Claude Desktop on 3P?**

In Claude Desktop 20.10192.0 or later on third-party (3P), set `rateChatsEnabled` to `false`:

```json
{
  "rateChatsEnabled": false
}
```

Update your devices before you deploy it, because an earlier version doesn't recognize the key.

A second route works in any version: setting `otlpDesktopLogLevel` to `off` also removes the reply rating buttons. It costs more, though, since it stops all of the desktop application's own events in the telemetry export to your collector, not just the `custom3p_reply_rated` records that ratings produce. If you want to keep those application events, update the devices and use `rateChatsEnabled`.